Darnell coaches math teachers at a school that plans everything from TEKS. He has seen materials arrive labeled with codes from a different framework, and his teachers then spend time matching them back to their own.

The k12-check-for-understanding skill in anthropics/k12-teacher-skills addresses this when the Learning Commons Knowledge Graph connector is available. Its base lookup is:

```
find_standard_statement(code="<code>", academicSubject="Mathematics")
```

When a teacher names a state framework, with TEKS, SOL, OAS, CA and MA given as examples, the skill has Claude also pass `jurisdiction="<state>"` to that call. Claude is told to use that framework's own codes rather than a CCSS proxy, meaning a CCSS code standing in for the state's standard. Darnell's teachers should name TEKS in their request so the rule applies.